**The preprocessing step in contextual retrieval**

Contextual retrieval adds a preprocessing step to a RAG (retrieval-augmented generation) pipeline, and the step runs before chunks are inserted into the retriever database. For each individual chunk, meaning each piece of a split document, the pipeline sends two things to Claude: the chunk and the original document. A prompt asks Claude to add context. The output is a short snippet that "situates" the chunk within the larger document.